Changing "twelve (12)" to "twenty-four (24)" is a word-level edit, preferred over rewriting the phrase. Turning "paid by the Buyer" into "paid and payable by the Buyer" is a phrase-level edit, preferred over rewriting the sentence. Inserting "(a)" and "(b)" to split a compound condition restructures a subclause and comes ahead of replacing the sentence, while replacing a sentence comes ahead of replacing the clause. These rungs aim at the smallest edit that reaches the team's playbook position, and they form the redlining ladder of the `/vendor-ai-review` skill (ai-governance-legal plugin, anthropics/claude-for-legal).